Traces for a ferry-booking concierge show calls to the weather and ticketing services, then a gap where Claude should be. The service relies on OpenTelemetry's `HTTPXClientInstrumentor` to record outgoing HTTP requests.

That instrumentor works by patching `httpx` itself. The Anthropic Python SDK uses `httpx2`, an API-compatible fork of `httpx`, so its requests go unseen by default. Sentry's `httpx` integration, `respx` and `pytest-httpx` have the same blind spot for the same reason.

Calling `httpx2.alias_httpx()` once at startup, before anything imports `httpx`, fixes this by making `import httpx` resolve to `httpx2` throughout the process:

```python
import httpx2

httpx2.alias_httpx()
```

Separately, the SDK emits a span for each request that it sends when the application registers an OpenTelemetry tracer provider.